**Calling Validate Plugin Marketplace Archive with curl**

Validate Plugin Marketplace Archive is the Claude API endpoint that reports whether a zipped plugin marketplace would synchronize into claude.ai, without connecting or storing it. From a shell, the curl request looks like this:

```bash
curl https://api.anthropic.com/v1/organizations/plugin_marketplaces/validate_archive \
    -H 'Content-Type: multipart/form-data' \
    -H 'anthropic-version: 2026-10-21' \
    -H "Authorization: Bearer $ANTHROPIC_API_KEY" \
    -F 'archive=@/path/to/archive'
```

The key must be an Admin API key with the `read:plugins` or `write:plugins` scope. The Plugins API is for Claude Enterprise organizations only, not for Claude Platform (Claude Console) organizations or those with HIPAA readiness enabled.